A hobbyist building a trivia game sees two names for Claude Haiku 4.5 in sample projects, one short and one ending in a date. Both are accepted by the Claude API, and she wants to know what she gives up by typing the short one.

```text
claude-haiku-4-5
claude-haiku-4-5-20251001
```

The first line is an alias. On the Claude API, the Claude 4.5 models have these shorter names, and each one points to the most recent dated snapshot for its minor version. The second line is a model ID, which identifies one pinned version.

Anthropic guarantees that the model behind a model ID remains constant for that ID's lifetime, and aliases fall outside this guarantee. The alias suits her if she wants whichever Claude Haiku 4.5 snapshot is most recent. If her question generator must stay on one version, she uses the dated ID.